To show that a tool wrapping a subagent fails safely, it is exercised without any model: one unit test confirms rejection when a required parameter is absent, another confirms that off-schema output is flagged on return. A further test is needed only if the wrapper now enforces a hard limit, for instance a required approval or a cap on the subagent's changes; a case that has to be refused is then sent straight to the tool and retained. That situation is uncommon, because the subagent's prompt and tools stay with it. Anthropic's single-agent-loop-kit prescribes these tests in step 4 of its skill.